A `configs` array can hold several objects, which lets one `agent_toolset_20260401` entry disable multiple tools in Claude Managed Agents (beta header `managed-agents-2026-04-01`). The entry below, placed in an agent's `tools`, turns off `bash` together with both web tools:

```json
{
  "type": "agent_toolset_20260401",
  "default_config": { "enabled": true },
  "configs": [
    { "name": "bash", "enabled": false },
    { "name": "web_fetch", "enabled": false },
    { "name": "web_search", "enabled": false }
  ]
}
```

Each object names one tool, and all three share the same toolset entry.